Attribution details for the Microsoft Playwright components bundled in one of Anthropic's quickstart projects are recorded in a file named NOTICE. The project is the Browser Automation Demo (browser-use-demo in the claude-quickstarts GitHub repository), whose README declares that it includes components from Microsoft Playwright and links to that file.